One pharmacy chain's store-hours bot sends each question to whichever Claude model is configured that week, always asking for a direct answer without reasoning first. Some weeks every call fails with a 400.

On the Claude API, the way to turn off thinking (the model's reasoning before it answers) differs by model, so the router needs a lookup:

- Opus 4.8 and Opus 4.7 accept `thinking: {type: "disabled"}`.
- Claude Opus 5 and Claude Haiku 5.5 accept `disabled` only when `effort` is `high` or below. At `xhigh` or `max` it is a 400.
- Claude Sonnet 5.5 needs `thinking: {type: "between_tools"}` instead.
- Claude Opus 5.5, Claude Opus 5.6, Claude Sonnet 5.6, Fable 5/5.1/5.2 and Mythos 5/5.1/5.2 reject `disabled` with a 400 at every effort level, so the router must never send it to them.